**Textbook passage: where latency experiments live**

Speeding up a Claude API application involves trying changes that may be thrown away. The `/claude-api latency-optimize` workflow of the claude-api skill therefore has rules about where experimental work is placed, and the place depends on what the user asked for and whether the user is present.

The lightest case is one in which no change was requested. A user who types the subcommand with nothing after it, asks a question, wants links, or says "change nothing" has not permitted edits. The experiment exists only as words: the diff is described and offered for approval.

The second case concerns settings that are merely being measured. These are kept in a test runner or behind a flag.

The third case is work done while the user is away. Here the application's files are left exactly as they were. Each change is made and timed in a copy of the project, placed in a temporary directory that the session can already write to. A new branch is not an acceptable substitute for that copy. When the work ends, every change comes back as a patch file, and this includes the code written to take the timings. A user returning to the project finds the application's files unchanged and a set of patches to read.

One restriction spans all three cases: version control stays under the user's hand. The workflow does not commit and does not switch branches without asking first.